A Claude API response value that may be a primitive rather than an object still maps to one struct in the Anthropic Go SDK. That struct, a response union, lists the object variants' properties and the primitive fields side by side. Two signs identify the primitive ones when reading the type definition: their tag has the form `json:"...,inline"`, and their names begin with `Of`.